**Q: It would be handy to create sessions and check queue stats while SSH'd into my Managed Agents worker host. Any reason not to?**

Yes: on the Claude API those calls use your Claude API key, and that key should stay off the worker host. With self-hosted sandboxes (beta) in Claude Managed Agents, the agent's tool calls execute on that machine, so they could read a key stored there.

Split the work across two machines. On your own machine, install the `ant` CLI or an SDK and use the Claude API key to create sessions and read queue stats. On the worker host, run the worker, which authenticates to its queue with a different credential, the environment key generated in the Claude Console.